**Storing short-lived tokens in a Zoom Cobrowse SDK integration**

Short-lived tokens belong in memory or cache only, if a Zoom Cobrowse SDK implementation mints them. That is the advice of the Zoom plugin's Cobrowse SDK reference (`partner-built/zoom-plugin` in the `anthropics/knowledge-work-plugins` repository), which divides its values into two groups: standard `.env` keys and runtime-only values. The storage advice appears with the second group. One name is listed there, `ZOOM_COBROWSE_SESSION_TOKEN`, and it does not appear in the table of standard `.env` keys.